**Two stages of agent work in Datadog Agent Observability: a comparison**

Datadog presents Datadog Agent Observability, an AI observability product marked "Powered by Claude" on the Claude Marketplace, as a way to both ship and run production-grade AI agents with confidence across the entire app stack. The two verbs match two sets of capabilities.

| | Shipping an agent | Operating an agent in production |
|---|---|---|
| What teams do | They build, validate and benchmark. | They trace and monitor. |
| What they examine | Prompts, models and configurations | Every workflow step, plus output quality, latency, token usage and errors |
| What they use | Structured experiments and evaluation datasets | Traces and monitoring of those four signals |
| Aim stated by Datadog | Shipping reliable AI agents faster | Catching regressions, detecting drift and controlling costs |

Several of these terms need a definition. An evaluation dataset is a set of cases against which a prompt, model or configuration is tested. Latency is the time a response takes. A regression is a change that makes something work worse than it did before, and drift is a gradual shift in behavior over time.

The two columns are linked by traces, the recorded steps of an agent's work. On the operating side, Datadog Agent Observability traces each step of a workflow. On the shipping side, its evaluation datasets are generated from production traces. What an agent did in production therefore supplies the material for benchmarking prompts, models and configurations.